**Who sees the Chat and Cowork unified page**

The Chat and Cowork unified page in the analytics dashboard, found under Apps, appears for every organization that is able to turn on the new unified Claude experience. On Team plans, that experience merges chat and Cowork into one conversation. The organization does not need to have it switched on yet: eligibility alone makes the page visible to admins who can view analytics.